# Self-test: true or false on Claude Managed Agents

Decide whether each statement about the beta Managed Agents API holds, then read the answer.

**1. "An agent that is no longer needed can be deleted through the SDK."**
False. In Python and TypeScript, `client.beta.agents` has `create`, `retrieve`, `update`, `list` and `archive`, and Go has `Agents.New`, `Get`, `Update`, `List` and `Archive`. Archiving is the only removal, and it cannot be undone. Versions are listed with `agents.versions.list`, or `Agents.Versions.List` in Go.

**2. "Session threads also lack a delete method."**
True. `sessions.threads` offers `list`, `retrieve` and `archive`. A thread's events are read with `sessions.threads.events.list` or `stream`, and Go names the latter `Sessions.Threads.Events.StreamEvents`.

**3. "Credentials are a top-level resource under `client.beta`."**
False. They sit inside vaults, at `client.beta.vaults.credentials` (Go: `Vaults.Credentials`). They support both `delete` and `archive`, along with `create`, `retrieve`, `update`, `list` and `mcp_oauth_validate`, which Go writes as `McpOauthValidate`.

**4. "A memory store request is safest with both beta values attached."**
False. Memory store endpoints take `agent-memory-2026-07-22` in place of `managed-agents-2026-04-01`, and sending the two together returns a 400. Calls through `client.beta.memory_stores.*` get the correct value from the SDK without extra code.

**5. "An application that uses Managed Agents can call the Files API without an `anthropic-beta` header."**
True. The Files API has left beta, and so has the Skills API. Neither needs a beta header.